**Direct export or relay: how Claude apps gateway sessions send telemetry**

OpenTelemetry data from a Claude apps gateway session takes one of two routes as of Claude Code 2.1.265, released September 8, 2026. That version also brought Claude Desktop and Cowork in line with terminal sessions by including `user.email` and `user.groups` in what they send through a gateway. As for the routes, the gateway's relay carries the data whenever no collector has been named. The export goes straight to a collector once the gateway's managed settings name one in `OTEL_EXPORTER_OTLP_ENDPOINT`.